**Azure AI Foundry authentication keys in Claude Desktop on 3P**

`inferenceFoundryApiKey`, `inferenceFoundryTenantId`, `inferenceFoundryClientId` and `inferenceFoundryAuthFlow` are Connection-category keys in the managed configuration of Claude Desktop on 3P (third-party). The app names them, in that order, Azure AI Foundry API key, Entra ID tenant ID, Entra ID client ID and Entra ID sign-in flow. The three Entra ID keys carry the Admin Console badge, which means they also work with Admin Console deployments. `inferenceFoundryApiKey` does not have that badge.